The UGC video pipeline, `pipelines/ugc-video.md`, is part of the QuickDesign skill in the GitHub repository anthropics/claude-plugins-community. It describes itself as the official method for producing talking-avatar and UGC (user-generated content) promo videos with the QuickDesign CLI, the command-line tool published as `@quickdesign/cli`. Its stated scope is broad: it tells the agent to use it for any video with a spoken script, regardless of total length.